Two engagements land on a group head's desk in the same week. In one, her bank shares advisory duties with another firm for a company making an acquisition. In the other, it leads the advice for a business reorganising its debts. She wants both labelled consistently with the rest of the book.

The deal-tracker skill, part of the investment-banking plugin in Anthropic's anthropics/financial-services repository, separates this into two fields during deal setup. Deal type is sell-side, buy-side, financing or restructuring. Role, meaning the bank's part in the deal, is lead advisor, co-advisor or fairness opinion. Her first engagement is a buy-side deal with the role co-advisor, and the second is a restructuring with the role lead advisor. Because the two fields are recorded separately, the tracker shows both what kind of deal it is and what the bank is doing on it.